**`vN/results.jsonl` and `vN/summary.json` as proof of completion**

`vN/results.jsonl` and `vN/summary.json` are the two files checked after an eval run in `/claude-api hillclimb`, the loop that improves a Claude-powered app against a fixed eval. `vN` is the round's directory. The results file should contain N×R rows (cases times repetitions), and the summary file should exist. These checks come before trusting the completion notification from the background command. If the row count falls short, the same runner command is launched again.